**Q: What does "In order to access this model, your organization or workspace must have data retention enabled." mean? Got it from Fable 5 on a one-line hello prompt.**

The `400 invalid_request_error` with that message is about an account setting, and your prompt is not the cause. Fable 5/5.1/5.2 and Mythos 5/5.1/5.2 require 30 days of data retention. If the organization or workspace is set to zero data retention (ZDR), or to any period shorter than 30 days, the Claude API fails all requests to these models, including perfectly valid ones.

Look at the retention configuration first and leave the request body alone until that is settled. Running these models under ZDR is possible only when Anthropic has expressly authorized it.